**Q: We handle very little IP work each month. Will admitting that to the ip-legal interview cut off features or change how it asks about enforcement?**

A low number won't block anything, because the answer is recorded in the practice profile "as context, not a gate." The cold-start interview of the ip-legal plugin (Anthropic's claude-for-legal repository) asks once, as a Part 1 follow-up, roughly how much IP work lands on your desk in a typical month. Clearance requests, enforcement matters, portfolio actions and clause reviews are its examples, and you report whatever dominates. Volume does affect the cadence of the ip-renewal-watcher agent. The posture questions stay the same whatever volume you give.